A recycling cooperative's developer was about to define several separate tool bundles for one Claude agent, one for each setting she wanted to change. A single value handles it in Claude Managed Agents (beta). The Rust type for the agent toolset is `BetaManagedAgentsAgentToolset20260401Params`, found in `anthropic::types::beta::agents`.

```rust
let toolset = BetaManagedAgentsAgentToolset20260401Params::new()
    .default_config(
        BetaManagedAgentsAgentToolsetDefaultConfigParams::new()
            .permission_policy(BetaManagedAgentsPermissionPolicy::auto()),
    )
    .add_config(BetaManagedAgentsWebFetchToolConfigParams::new().enabled(false))
    .add_config(BetaManagedAgentsWebSearchToolConfigParams::new().enabled(false));
```

`.default_config(...)` accepts a `BetaManagedAgentsAgentToolsetDefaultConfigParams`, and the permission policy rides on it. `.add_config(...)` is called once per tool config and can be chained, as the two web tool lines show. The finished toolset is attached to the agent's params with `.add_tool(toolset)`. Under the `auto` policy a tool call can pause for approval, so her event-streaming loop has to answer those pauses.